**Compaction as the sanctioned boundary**

Compaction, which replaces older history with a summary, is the one sanctioned boundary where a conversation's prefix legitimately changes under preserved thinking. The prefix is the content sent ahead of a `thinking` block. On models such as Claude Fable 5.2, Claude Mythos 5.2 and Claude Sonnet 5.5, the Claude API checks each replayed block against the `system` prompt, `tools` and earlier messages that produced it. A harness should name compaction events as compaction in its logs.